**I changed my Go code from `client.Messages.New` to the beta version and it stopped compiling. Isn't it the same endpoint?**

The path is the same, but the types are not. Anthropic's Go SDK (anthropic-sdk-go) groups beta methods under `client.Beta`, for example `client.Beta.Models`, `client.Beta.Messages`, `client.Beta.Messages.Batches` and `client.Beta.Agents`, and these use `Beta`-prefixed parameter and response types. Both message calls send POST /v1/messages:

```go
// params is an anthropic.MessageNewParams; msg is *anthropic.Message
msg, err := client.Messages.New(ctx, params)

// betaParams is an anthropic.BetaMessageNewParams; betaMsg is *anthropic.BetaMessage
betaMsg, err := client.Beta.Messages.New(ctx, betaParams)
```

To fix the build, construct an `anthropic.BetaMessageNewParams` in place of `anthropic.MessageNewParams`, and update any code that expects `*anthropic.Message` to accept `*anthropic.BetaMessage`.